**Q: Is there a name for the setup where one part of my Claude app generates something and another part checks it?**

That is the evaluator-optimizer pattern, one of the workflow patterns used when building with the Claude API. A workflow is a series of calls to Claude that follows predetermined steps, and this pattern divides the work between two roles. The producer takes input and creates output. The grader evaluates that output against some criteria. In an app that models metal parts from images, for instance, the producer builds and renders a model, and the grader compares the rendering with the original image. Output the grader doesn't accept returns to the producer with feedback.